**The IP Counsel Plugin: scope and limits**

The IP Counsel Plugin, identified as `ip-legal`, is part of Anthropic's claude-for-legal GitHub repository. It supports intellectual property practice in five fields: trademark, copyright, patent, trade secret and open source. Within those fields it drafts and triages cease-and-desist letters and DMCA takedowns, both when the user is sending and when the user is responding. It also runs first-pass trademark clearance and freedom-to-operate (FTO) triage, reviews the IP clauses in agreements, tracks registrations and renewal deadlines, and checks open source license compliance.

The plugin's README divides the labor between tool and lawyer. It states: "Every output is a draft for attorney review — cited, flagged, and gated — not a legal conclusion." The plugin reads the documents, applies the user's playbook, finds the issues and drafts the memo. A lawyer then reviews, verifies and decides.

Three safeguards support that division, according to the README. Citations carry a tag showing their source, so a reader can tell which came from a research tool and which still need checking. Privilege markers are applied conservatively so that nothing is waived by accident. Consequential actions, namely filing, sending and executing, are gated behind explicit confirmation.

One task is excluded outright: the plugin does not draft patent claims. Its README calls patent prosecution with claim strategy "a specialist craft that needs a patent agent or patent attorney" and says it should not be outsourced to a generalist tool. The README confines patent work to FTO triage, which asks whether a product is blocked by someone else's patent, along with IP clause review in agreements, portfolio renewal tracking and infringement triage.